"Please keep the summary short" looks harmless when tacked onto the end of your tool output, but it closes the assistant turn in the Claude API. While a server tool (run by the API) and a client tool (run by you) share a turn, any block that trails your results marks that turn as over. Hold such a remark until the turn has finished, then send it as a separate user message. The reply that resumes the turn should contain `tool_result` blocks and nothing else.